Beekeepers dictate hive inspections into a phone app, which turns them into a large JSON record through `claude-sonnet-5-6`. After a teammate fixed a typo in one field's help text, the next response was slow to start. A week later, with no edits at all, a similar pause showed up.

Both delays fit how structured outputs work on the Claude API. A JSON output schema is compiled before Claude runs, and for a large schema that step can add latency. Compilation follows any change to the schema, and a corrected `description` counts as a change. It can also happen again for a schema that is exactly the same as before.

The team can avoid needless compiles by keeping the schema fixed and putting per-inspection details in the prompt. The app's loading state should still allow for an occasional slower start.